Which class adds a system instruction partway through a conversation in the Claude C# SDK depends on the path that the request takes. Code on the regular, non-beta path adds a `SystemMessageParam` to its messages. Code that goes through the SDK's beta path needs the beta counterpart for that entry, and its name is `BetaSystemMessageParam`.